A department head at a climate research center wanted to know whether his staff had really taken up the Claude Science desktop app. His method was an email poll each month, which half the team ignored, and he had no interest in reading what anyone had typed.

Usage analytics, one of the controls available to an organization, answers his question directly. It shows adoption metrics and session metrics for Claude Science, so uptake is visible without asking people to self-report. Conversation content isn't part of it: the analytics can show that the app was used, but not the prompts or replies inside a session.

The desktop app has closed, with access ending on December 16, 2026 (January 8, 2027 for Enterprise). Claude Science is now in Claude.